**Q: We're about to upgrade the Zoom Probe SDK. I assume we should revisit our allow/warn/block thresholds when we do. Am I right?**

You are right. The probe-sdk skill in the Zoom plugin for Claude, which is partner-built and sits in the anthropics/knowledge-work-plugins repository, advises recalibrating readiness policy thresholds whenever the Probe SDK is upgraded. Those thresholds are the explicit `allow`, `warn` and `block` levels defined per output signal for network, audio and video outcomes. The skill names a second trigger too: a change in the browser support baseline calls for the same recalibration. It also advises keeping the policy versioned, with a label such as `policy_version=2026-02`, and logging that version with each final report.